**"Claude Science needs to be set up first"**

"Claude Science needs to be set up first" is a message Claude can show while you're adding the Claude Science plugins. The fix has two steps: reload the page, then add Claude Science at claude.ai/science. Two related setup failures have a shorter fix. If the setup window doesn't open, or a notice says that Claude Science couldn't be turned on, reload the page and try again. Claude Science is in beta and needs a paid plan.